A property manager wants Claude to collect maintenance requests from a tenant portal that shows nothing until someone signs in. The easy route is to hand over the manager's administrator login, which can also edit leases and change account settings.

That login is a poor fit for the browser use tool (`browser_toolset_20260801` on the Claude API), which has Claude read and act on webpages in the application's browser. Page text can carry a prompt injection, meaning instructions written to divert Claude. Isolating Claude from sensitive data and actions limits what such an injection can reach.

When a task can't avoid a logged-in session, two measures apply. Use a dedicated low-privilege account, here one created for reading requests. Keep human confirmation on account-changing actions as well, so a person approves any such step before the application performs it.